A newsletter tool is moving its Claude-written article intros from a v1 prompt to v2. The developer had a model score each version separately and subtracted the averages, but "engaging" is fuzzy and she doesn't trust the gap.

A pairwise blind comparison fits this eval. A judge model reads the input and two candidate outputs, typically the current system's and a baseline's, and picks the better one, optionally against a short rubric. When quality criteria are fuzzy, this tends to be more accurate than scoring each side alone and subtracting, because judges are better at deciding which of two outputs is better than at placing one on an absolute scale. It is the natural method for comparative questions such as a model migration or v1 versus v2. She would hand the judge each article with both intros and report a win rate.